**`402 linked_organization_spend_limit_reached`: three things to check**

`linked_organization_spend_limit_reached` is a Claude API `402` in Claude Platform linked billing (beta), and the response doesn't say which limit applies. A person with the Admin or Billing role at the customer checks these in the Claude Console:

- **Spend cap for your app:** on your app's page under Linked platforms, where they can set or raise it. A cap set there replaces their default cap for all linked platforms.
- **Organization's monthly spend limit:** under Spend limits, where they can raise it.
- **Credit balance:** on the Billing page, where they can buy credits.